LEARNINGS.md, the deployment notes in Anthropic's archived GitHub repository anthropics/riv2025-long-horizon-coding-agent-demo, recorded a logging gap in the agent container. Python `logger.info()` calls made inside the container might not appear in CloudWatch, even after two earlier problems were fixed: the `-DEFAULT` log group suffix and the IAM permissions. CloudWatch did show a stream named `otel-rt-logs`, and its creation confirmed that the ADOT telemetry sidecar had initialized. The stream nevertheless stayed empty.